On a hotel's in-room tablet, the concierge chat freezes each fragment of an answer as soon as its first words are drawn. Source markers for the guest directory go missing, because they show up after the fragment is locked. The developer needs to know when a fragment is really finished.

An example Claude API stream with citations shows the boundaries. On the Messages API, its events run in this order:

1. `message_start`
2. `content_block_start` with `index` 0
3. `content_block_delta` with `index` 0, carrying a `text_delta`
4. `content_block_delta` with `index` 0, carrying a `citations_delta`
5. `content_block_stop` with `index` 0
6. `message_stop`

A `citations_delta` delivers one citation for the current text block, and in this example it follows the text while sharing its `index`. The tablet should keep the fragment open until `content_block_stop` arrives for that index, and treat `message_stop` as the end of the message.